**How to prepare to build a customer support chatbot with Claude in Python**

These steps get you ready to follow Anthropic's customer support agent guide for Claude Platform. The finished chatbot, illustrated with car insurance, answers questions about products, keeps to its subject, and generates quotes by way of tool use (Claude asking for an external API to be called).

**1. Meet the prerequisites.** You need Python 3.10 or later and a Claude API key. The key goes in the `ANTHROPIC_API_KEY` environment variable.

**2. Install the packages.** Three are required:

```bash
pip install anthropic streamlit python-dotenv
```

**3. Outline the ideal conversation.** Before building, describe how and when you expect a customer to interact with Claude. The technical requirements of your solution follow from that outline. It can be useful to write the actual words of the exchange, because doing so gives you a feel for the tone, response length, and level of detail you want from Claude.

**4. Split the conversation into tasks.** A support chat wraps several jobs into one interaction, including question answering, information retrieval, and acting on requests. List every task that Claude should be able to perform. With that list you can prompt and evaluate Claude on each task, and you can see the range of interactions that your test cases need to account for. Some teams find it helpful to draw an interaction flowchart showing the points where a conversation can branch, depending on what the user asks for.